**Why a request without an error may still have invalid thinking**

Code that watches only for a 400 status can miss a problem with returned thinking blocks. On models with preserved thinking, a request whose history, `system`, or `tools` changed after a block was produced might be rejected or might go through. By default, Claude Sonnet 5.6 rejects it with a 400 error, and Claude Sonnet 5.5 may or may not. The defensive design on Claude Platform therefore covers both outcomes of a failed prefix check.